A graduate student wants Claude Code to run shell commands in a course project that he downloaded. His laptop also holds his thesis drafts, and he dislikes the idea of a command wandering through other folders or contacting arbitrary servers. So far he has coped by reading each command closely before letting it run.

Claude Code's sandbox mode fits this need. It is one of the built-in security features, and it lets Bash commands run in a sandboxed environment that restricts both filesystem access and network access. Permission rules answer a different question, namely whether a tool call runs, is blocked, or asks for approval first. The sandbox limits what a Bash command can reach once it is running. If he uses the sandbox's auto-allow mode, some critical-path removals in inline scripts run without the usual approval.